**Q: Need a cheat sheet: per language, how do I inject `user_profile_id` into the body on an earlier `bedrock-runtime` SDK?**

With an earlier Anthropic SDK for Claude on Amazon Bedrock (`bedrock-runtime`), you add the end customer's user profile ID to the request body yourself. The option is called `extra_body`, with these names in the other languages:

* Go: `option.WithJSONSet()`
* Java: `.putAdditionalBodyProperty()`
* PHP: `extraBodyParams`
* Ruby: `request_options: {extra_body: {...}}`
* Rust: `.extra_field()`
* TypeScript: `body`
* C#: `MessageCreateParams.FromRawUnchecked()`

The last two need extra care. They swap out the whole body, so pass all of the request's fields along with `user_profile_id`. In every language, leave the other body fields untouched, since the SDK forms the URL from `model` and, when streaming, `stream: true`.